Coverage in the `claude-api` Agent Skill, which gives Claude reference material for building on the Claude API, depends on the language. For Python, TypeScript, C#, Go, Java, PHP and Ruby it includes the Messages API SDK, the tool runner (beta) and Claude Managed Agents (beta). For cURL it includes the Messages API and Managed Agents (beta), but the tool runner does not apply. Rust, Swift and C++ are unsupported languages, and for them the skill provides cURL/raw HTTP examples.